**Two inventories: what an agent is configured with, and what its computer holds**

Developers sometimes picture Agent Skills as text pasted into an agent's settings. Listing the two sides of the architecture separately shows where the content really sits.

**Inventory one: the agent configuration**

- The core system prompt.
- The equipped Skills, for example bigquery, docx, nda-review, pdf, pptx and xlsx.
- The equipped MCP servers, which connect to remote MCP servers elsewhere on the internet.

From each equipped Skill, one small piece is always loaded at startup. It is called Level 1 and consists of the `name` and `description` in the YAML frontmatter, at roughly 100 tokens per Skill:

```yaml
---
name: pdf-processing
description: Extract text and tables from PDF files, fill forms, merge documents. Use when working with PDF files or when the user mentions PDFs, forms, or document extraction.
---
```

**Inventory two: the agent virtual machine**

- Bash, Python and Node.js.
- A file system with one directory per Skill, such as `skills/bigquery/`, `skills/docx/`, `skills/nda-review/` and `skills/pdf/`.

This machine is a code execution environment in which Claude has filesystem access, bash commands and the ability to run code. Directories vary in size: `skills/nda-review/` holds only `SKILL.md`, while `skills/pdf/` adds `forms.md`, `reference.md` and `extract_fields.py`.

**Why the split matters**

The bulk of a Skill lives in the second inventory, where a file consumes no tokens until Claude accesses it. An author can therefore add comprehensive API documentation, a large dataset or a long set of examples, and pay nothing in context for whatever goes unused. Bundled content has no practical limit for that reason.